`approval_state` gates the entire payload of the supplier-caused flag, the contract by which the claude-for-manufacturing plugin's `root-cause-capa` skill reports a vendor-caused defect to `supplier-quote-request`. A flag marked `draft` is only a finding to review. A sourcing action starts only when the flag carries this value:

```yaml
approval_state: approved
```

The consuming skill, `supplier-quote-request`, must never infer approval from the fact that a flag exists.